**Q: I'd love one Claude Code skill for fixing GitHub issues, rather than editing it for each issue number. Can skills take input?**

Yes. Both you and Claude can pass arguments when invoking a skill. Write the `$ARGUMENTS` placeholder in the skill's content, and Claude Code replaces it with whatever follows the skill name:

```yaml
---
name: fix-issue
description: Fix a GitHub issue
disable-model-invocation: true
---

Fix GitHub issue $ARGUMENTS following our coding standards.
```

Typing `/fix-issue 123` puts `123` where the placeholder was, so Claude receives `Fix GitHub issue 123 following our coding standards...` The same skill then works for any issue number you type after its name.